# What Anthropic measured when Claude models were upgraded within a family

An upgrade within a family replaces a model with a newer version of the same line, such as one Claude Opus with a later Claude Opus. The yardstick is cost per solved task, which counts spending on failed attempts too. Per-token comparison misleads, since identical text takes about 30% more tokens on Claude 4.7 and later models and so makes them appear pricier by construction.

Across Anthropic's coding benchmarks, no such upgrade solved fewer tasks, and most lowered the cost per solved task. Two upgrades on SWE-bench Pro problems cost more per solved task while also solving more: Claude Opus 4.8 to Claude Opus 5, and Claude Fable 5.1 to Claude Fable 5.2 at `high` effort. Research work broke the pattern differently: Claude Fable 5.2 was cheaper per task than Claude Fable 5.1 at every effort level, and its scores were lower.

Three upgrades show where savings come from:

| Benchmark | Upgrade | Success rate | Cost |
| --- | --- | --- | --- |
| SWE-bench Pro subset | Opus 5 (default `high`) to Opus 5.5 (default `medium`) | 91.9% to 92.8% | 78% less per solved task |
| Terminal-Bench 3, `high` | Opus 4.8 to Opus 5 | 15% to 41% | $63 to $28 USD per solved task, 56% less |
| Claude Managed Agents task set, one run per model | Haiku 4.5 to Haiku 5.5 at `medium` | 62% to 93% | About 84% less per passed attempt |

In the first row the older model already solved most tasks, so cheaper attempts produced the saving. In the second the older model mostly failed, so the pass rate decided it. The Haiku upgrade improved both quantities: more attempts passed, and token cost per attempt dropped from $0.041 USD to about $0.010 USD.